Developers making ordinary API calls notice little after a migration, whereas the people who pay invoices and grant access see most of the change. That split arises because billing and authentication are the parts that shift to AWS, and daily usage follows the first-party Claude API. One check is still worth making: compare the features your application depends on against the listed feature limitations, since certain ones differ or are unsupported on Claude Platform on AWS.